Once Claude has fetched a page with the `web_fetch` server tool and used your shell-command tool in one turn, the user may ask a follow-up question. The Claude API request for that question carries the entire earlier exchange in sequence. First comes the response holding the tool calls, sent as an `assistant` message. Your user message with the `tool_result` blocks follows. The response that delivered the server tool's result comes third, again as `assistant`. No special handling applies: this is ordinary tool-use history, accumulated in the `messages` array.